Ravi, an IT administrator, gets a 403 when he tries to view a service login held in a Claude Tag Bundle. His runbook has a single entry for "403", and it doesn't tell him enough.

For the Claude API's beta Get Bundle Credential endpoint, the status alone can't distinguish the cases, because all four of its specific error codes use HTTP status 403:

- `api_key_scope_missing`
- `claude_tag_writes_not_enabled`
- `compliance_configuration_restricted`
- `organization_level_scoped_api_key_required`

The code is the value of `error.details.error_code` in the response body. Ravi reruns `GET /v1/organizations/claude_tag/bundles/{bundle_id}/credentials/{credential_id}`, reads that field and splits his runbook entry into four. He leaves room for the general HTTP errors, which the endpoint can return too.